**`scan_unavailable`: three patterns, two responses**

What `scan_unavailable` should trigger in a Claude Enterprise Plugins API security inventory depends on how it appears.

- On every scanned plugin in a response: results might be unavailable. Skip the `content_scan` tests for those plugins in this run, and do not treat the reading as a change that calls for downloading an already reviewed version again.
- On one plugin while others read differently: flag that plugin.
- On the same plugin for several runs in a row: flag it as well.